Garden centre staff use an internal Go tool to ask Claude about suppliers' seed catalogues. Some catalogues are PDFs linked on supplier websites, and others arrive as plain text. So far the tool downloads every linked PDF and base64-encodes it, and the developer wonders whether the text files must be converted to PDF too.

Neither step is required. In the Anthropic Go SDK for the Claude API, `anthropic.NewDocumentBlock` accepts more source types than `Base64PDFSourceParam{Data: ...}`. A PDF at a web address uses `URLPDFSourceParam`, and a plain-text document uses `PlainTextSourceParam`.

```go
linked := anthropic.NewDocumentBlock(anthropic.URLPDFSourceParam{URL: "https://..."})
plain := anthropic.NewDocumentBlock(anthropic.PlainTextSourceParam{Data: catalogueText})

msg := anthropic.NewUserMessage(linked, plain, anthropic.NewTextBlock("Compare these catalogues"))
```

The field name differs by source: `URL` for the linked PDF, `Data` for the text. `MediaType` and `Type` are set automatically in both cases.